A fluid-dynamics researcher wants Claude to work on his university's cluster, but the cluster doesn't let programs keep running on the node where he signs in.

Claude Science (beta, paid Claude plans) can still connect the cluster as his own compute if the connection lives inside a job rather than on the login node. He starts a job with:

```bash
srun --pty bash -l
```

Then he runs the **Add compute** command there, inside the job.

Two limits come with this setup. The compute node that hosts the job needs internet access. The connection also lasts only as long as the job, so it ends when the job does.